**How do I block until any one background job finishes, and also check without blocking? Python, Claude async tools.**

One function does both. With async tools on the Claude Messages API, your application tracks the calls it answered with `"status": "running"`. Keep their futures in a dict keyed by `tool_use` id and pass them to `futures.wait`:

```python
from concurrent import futures

running: dict[str, futures.Future[str]] = {}

def collect(seconds: float):
    futures.wait(running.values(), timeout=seconds, return_when=futures.FIRST_COMPLETED)
    finished = []
    for tool_use_id, future in list(running.items()):
        if future.done():
            del running[tool_use_id]
            finished.append((tool_use_id, future))
    return finished
```

`FIRST_COMPLETED` returns when one call finishes, or after `seconds` at most. Remove every future that is `done()`, since several may be, and build each one's final `tool_result`. A timeout of 0 skips the waiting and collects only the calls that have already finished.